**I wrapped my guard in try/except and return `{}` on errors, as good practice. I also set the block-on-failure option, so I'm covered, right?**

You aren't. The Claude Agent SDK doesn't count a hook callback as failing if it catches its own error and returns `{}`. An empty object is the valid way to say "no opinion", so `on_failure="block"` in Python, or `onFailure: "block"` in TypeScript, has no failure to act on. For a `PreToolUse` hook, which runs before a tool call, the call moves on to the normal permission flow.

In a guard callback, let the error propagate, and keep `{}` for the cases where the check ran and had no opinion. The block option requires Python Agent SDK v0.2.177 or TypeScript Agent SDK v0.3.317, or later.